Marco, a hobbyist game developer with a Claude Max subscription, is thinking about signing up to be one of Anthropic's testers. He has never switched on the setting that lets Anthropic use his chats to improve Claude, and he assumes that leaves his data out of training no matter what he joins. The program he is considering is Anthropic's Trusted Tester Program, and joining it is given as an example of explicitly opting in to training. For consumer products such as Claude Free, Pro and Max, and for Claude Code used from those accounts, an explicit opt-in is its own condition under which Anthropic will use chats and coding sessions, including to improve its models. Marco should treat joining as agreeing to that use.